A product designer at a small furniture retailer has finished twelve customer interviews and now has a folder of transcripts with no clear story in them. She wants to know which complaints repeat, which kinds of shoppers she is hearing from, and what her team should fix first.

The research-synthesis skill is built for this job. It belongs to the Design plugin in Anthropic's GitHub repository anthropics/knowledge-work-plugins, in the file design/skills/research-synthesis/SKILL.md. The skill synthesizes user research into themes, insights and recommendations, distilling raw data into patterns, user segments and prioritized next steps. Those three outputs match her three questions. She can add the plugin, which is designed primarily for Cowork and also works in Claude Code, with these commands:

```bash
claude plugin marketplace add anthropics/knowledge-work-plugins
claude plugin install design@knowledge-work-plugins
```